**A cheaper model for ranking, another for writing and extraction**

Scoring summaries against a query is the step that the Claude Cookbook guide "Summarization with Claude" assigns to a cheaper, faster model, while summarizing and clause extraction use a different one. In the guide's Summary Indexed Documents example, written in Python, the models line up with the methods as follows:

- Generating document summaries (`_generate_legal_summary`): `claude-sonnet-5-5`
- Ranking the summaries for relevance (`rank_documents`): `claude-haiku-5-5`
- Pulling out relevant clauses (`extract_relevant_clauses`): `claude-sonnet-5-5`